A team that already reveals and withdraws tools by reference with `mid-conversation-tool-changes-2026-07-01` may want to start writing full tool definitions into messages too. On the Claude API, one beta header handles both, so the older one can come off the request. Their placement logic carries over unchanged, and a tool change directly following a paused assistant turn remains disallowed. The header that covers changes by value and by reference together is `inline-tools-2026-09-15`.